**Firmware engineers flagged as non-users**

A robotics startup is planning training sessions and wants a list of employees who have never tried Claude Code. The script that builds the list names the whole firmware group, although those engineers code with it daily. Their setup runs Claude Code through Amazon Bedrock.

The script reads user activity from the Claude Enterprise Analytics API, which reports engagement, adoption, and cost data across Claude products for Claude Enterprise organizations. That API has a known limitation: when an organization uses Claude Code through Amazon Bedrock, it does not return Claude Code activity for that usage.

Empty Claude Code figures for these engineers therefore say nothing about whether they use the tool. The developer should exclude anyone who works through Amazon Bedrock from the "never tried it" list and state on the report that this usage is not covered.